Marcus maintains a hand-edited list inside his research tool. It records which login providers expect an explicit request for long-lived access and which do not, and every new Model Context Protocol (MCP) server that his lab adopts means another entry.

The list can be replaced with a lookup. Under MCP SEP-2207 (OIDC-Flavored Refresh Token Guidance, created 2026-02-04, Final), an MCP client can detect support for the `offline_access` convention by reading the Authorization Server Metadata and checking whether `scopes_supported` contains `offline_access`. That scope lets clients explicitly request refresh tokens.

When it is present and the client wants a refresh token that it can store securely, the client MAY add `offline_access` to the scopes from the resource server. The field to check belongs to the Authorization Server, since MCP Servers SHOULD NOT list it in Protected Resource Metadata. The current MCP specification holds the authoritative requirements.